**Column pruning: check `field:` and `datum.X`**

Column pruning, the second step in the `build-mcp-app` payload-budgeting strategy from Anthropic's mcp-server-dev plugin, shrinks an MCP tool result by keeping only the columns that the widget's rendering spec uses. Finding them means walking the spec for `field: "..."` keys and also for `datum.X` or `datum['X']` inside expression strings. A `calculate` transform is the trap: when it aliases a column, the alias shows up as `field:`, but the underlying column appears only as `datum.X`. Removing that underlying column leaves the widget with NaN.